**Retrospective: why one latency dashboard misled a translation team on the Claude API**

*What happened.* A team ran two workloads through the Claude API: an editor panel where translators request a suggestion and wait for it, and an overnight job that translates a product catalog. Their dashboard showed a single latency figure for both. Translators complained that suggestions occasionally took far longer than usual, and the figure could not explain it.

*First error: the blended number.* Interactive and nightly traffic had been averaged together, and such a figure misleads. The team split them, and from then on the panel and the job each had a separate profile, a separate ranked list of changes and a separate report.

*Where the real numbers came from.* The application already recorded a timestamp for every call along with the `usage` object the Claude API returns. Rolling those records up per task gave real timings with no API charge, which made them the cheapest evidence available.

*Second error: treating outliers like the average.* The draft plan targeted the typical wait, although the complaint concerned the slow tail, meaning the minority of tasks that take longest. The typical wait and the tail respond to different levers (a lever is a change that can shorten the wait). The team set the plan aside and first investigated why those particular suggestions were slow.

*Third error: streaming everywhere.* Someone had proposed streaming responses for the overnight job. Streaming improves the wait a person feels more than it improves total time, and nobody watches catalog translations arrive, so the item was removed from that job's list.

*Status.* Candidate changes for the panel remain proposals until a measurement shows the wait fell and the project's eval, its quality test, shows that answers held.